# Self-Test: Matching Tasks to Plugins API Endpoints

The Plugins API for Claude Enterprise organizations has 18 endpoints in five resources: plugins, plugin versions, installation settings, shares and plugin marketplaces. Try each question before reading its answer.

**What separates uploading a plugin from uploading a version?**
`POST /v1/organizations/plugins` uploads a new plugin, while `POST /v1/organizations/plugins/{plugin_id}/versions` adds a version to an existing one. `GET` on those paths lists the organization's plugins and the plugin's version history, respectively.

**Which three methods work on `/v1/organizations/plugins/{plugin_id}`?**
`GET` looks the plugin up, `DELETE` deletes it, and `POST` selects the version members are served, for a rollback or a promotion.

**How do you get the files of one version?**
Call `GET /v1/organizations/plugins/{plugin_id}/versions/{version}/content`. Without the `/content` suffix, the path looks up the version itself.

**Which resource consists of a single read-only endpoint?**
The answer is shares. `GET /v1/organizations/plugins/{plugin_id}/shares` reports who a member has shared their own plugin with.

**You need a marketplace's ID. Where do you look?**
`GET /v1/organizations/plugin_marketplaces` finds it, and `GET /v1/organizations/plugin_marketplaces/{marketplace_id}` retrieves the marketplace once the ID is known.

**What does `POST /v1/organizations/plugin_marketplaces/{marketplace_id}` change?**
It sets the default installation setting for that marketplace's plugins. Installation settings govern who can use an organization-owned plugin.

**Can content be checked before a marketplace is connected?**
Yes, it can. The two validation endpoints are `POST /v1/organizations/plugin_marketplaces/validate_repository` and `POST /v1/organizations/plugin_marketplaces/validate_archive`.